**Q: I've worked with Zoom's Commerce API for a while, and my understanding is that a subscription's change history has its own endpoint, nested under the subscription path. Is that correct?**

Yes. The endpoint is `GET /commerce/subscriptions/{subscriptionNumber}/versions`, with operation ID `getSubscriptionVersions`. It adds `/versions` to the path for a single subscription and returns the changes, or versions, for the subscription number you supply:

```
GET https://api.zoom.us/v2/commerce/subscriptions/{subscriptionNumber}/versions
```

In `commerce.md`, the Zoom Commerce API inventory in the partner-built Zoom plugin of Anthropic's knowledge-work-plugins repository, its summary reads "Gets subscription changes/versions for a given subscription number." It is a distinct operation from `getSubscriptionDetails`, which uses the same path without the `/versions` suffix.